The tunnel stack behind an MCP tunnel in Claude Enterprise carries three credentials with end dates: a connect token, a server certificate and a certificate authority (CA). If any single one of them expires, requests sent through the tunnel fail. Each credential therefore gets a reminder of its own, set against its own expiry date, with the replacement or renewal check finished before that date arrives.